The `design-handoff` skill, which is part of the design plugin in Anthropic's GitHub repository anthropics/knowledge-work-plugins, treats edge cases as one of the areas that a developer handoff should include. It lists four of them: minimum and maximum content, international text, slow connections and missing data. For international text, the skill notes longer strings as the concern.